Express authorization from Anthropic is the only route by which an organization on zero data retention (ZDR) can use the previous Fable. Without it, calls end in `400 invalid_request_error`, and dropping back to Claude Fable 5 does not avoid the error, since ZDR organizations get it there too. The cause is the 30-day retention requirement that comes with Covered Model status, which applies to Claude Fable 5.1 (`claude-fable-5-1`).